Claude in claude.ai can produce an actually random number when the request asks for a generator, as Claude Academy's beta course AI Fluency for Scientists demonstrates with this prompt in a new chat:

```
Make a small random number generator and use it to pick a random number between 1 and 10.
```

With this wording, the course explains, Claude is no longer predicting the likeliest answer. It writes a short program, runs it, and reports the result.